**Can my error handler log "session expired" on a 404?**

*Branching on status codes for single-session lookups in the Compliance API.*

That label would sometimes be wrong. For a local session (a Claude Enterprise session on a user's machine), `GET /v1/compliance/apps/sessions/local/{session_id}` returns one 404 for four cases without distinguishing them:

- The session does not exist.
- It is outside the organizations your key can read, including under another parent organization.
- Zero data retention is in effect for it.
- All of its calls have aged past retention.

A malformed ID is separate and returns 400. On success, the body is the same session object that the list endpoint returns, with no envelope and no transcript content; transcripts come from the `/messages` endpoint for that session.